**We run Claude through Claude Platform on AWS. I figured I'd delete an external key config with my usual bearer token against api.anthropic.com. Is that how it works?**

On Claude Platform on AWS the Delete External Key call (beta organization API) looks different. It goes to the regional `aws-external-anthropic` host, is signed with AWS Signature Version 4 (SigV4) using your AWS credentials, and carries an `anthropic-workspace-id` header:

```bash
curl https://aws-external-anthropic.$AWS_REGION.api.aws/v1/organizations/external_keys/$EXTERNAL_KEY_ID \
    -X DELETE \
    -H 'anthropic-version: 2026-10-21' \
    --aws-sigv4 "aws:amz:$AWS_REGION:aws-external-anthropic" \
    --user "$AWS_ACCESS_KEY_ID:$AWS_SECRET_ACCESS_KEY" \
    -H "x-amz-security-token: $AWS_SESSION_TOKEN" \
    -H "anthropic-workspace-id: $ANTHROPIC_AWS_WORKSPACE_ID"
```

The session token travels in `x-amz-security-token`. As with the direct Claude API, the delete is rejected while any workspace still references the config.